**Q: How does the deposition outline set up a fact that helps our side? I'd like to know what I'll actually see on the page.**

A good-fact section in the `/deposition-prep` outline template (litigation-legal plugin, Anthropic's claude-for-legal repository) has three parts. It states a goal: establishing the fact for use at summary judgment or trial. Next it lists the supporting documents, each with its Bates number (the identifier on a produced document), a description and why it matters. Last comes a sequence of closed questions that builds to the admission.

```markdown
## II. [Good fact topic]

**Goal:** Establish [fact] for use at summary judgment / trial.

**Documents:**
- [Bates] — [description] — [why it matters]

**Questions:**
[The sequence. Each question closed. Build to the admission.]
```